# Design note: network paths for a third-party Claude Desktop deployment

**Context.** An organization runs Claude Desktop as a third-party (3P) deployment on Azure AI Foundry and prefers to send traffic through infrastructure that it operates. The options below arrived in v2.110.0 (2026-09-15).

**Inference traffic.** Foundry requests normally go to the resource's own endpoint. The `inferenceFoundryBaseUrl` key sends requests from Chat, Cowork and Code through the organization's gateway or proxy instead. Its value is the same one that Claude Code takes in `ANTHROPIC_FOUNDRY_BASE_URL`.

**Catalog traffic.** The release made the model picker's names, descriptions, and thinking or effort options follow Anthropic's published Claude Code model catalog, without altering the configured model list or order. There are three ways to handle the fetch:

| Option | Network request | Result |
|---|---|---|
| Default | `downloads.claude.ai`, every 5 to 15 minutes | Signed catalog, with the last fetched or bundled copy kept when the host is unreachable |
| `modelCatalogUrl` | A mirror inside your network | Catalog and signature file, still verified against the key built into the app |
| `modelCatalogEnabled` set to `false` | None | The app's built-in labels |

The app already uses `downloads.claude.ai` for workspace and Claude Code downloads, so the default adds no new host. A mirror must serve the signature file as well as the catalog.

**Sign-in redirect.** Browser sign-in defaults to the redirect host `127.0.0.1`. For identity providers that accept only `localhost` in a registered redirect URI, the release added `redirectHost` to `bootstrapOidc`, to `inferenceGatewayOidc` (interactive gateway sign-in) and to `inferenceVertexWorkforceOidc` (Vertex workforce sign-in).